**A thread's context window fills up**

Filling the context window leaves a Claude Code project thread in one of two states. Sometimes the notice states that work continues in a fresh session, and no action is needed from you. Without that statement, the leftover work needs a new thread, which you request from Claude in the project conversation. Either way the notice reads "Claude ran out of context on this turn". It's part of Projects, the public beta on Pro, Max, Ultra, Team, and Enterprise plans in which Claude runs tasks as parallel threads.